Products, product categories, product groups and product suppliers each appear in the tool names of the Bling plugin in the Claude marketplace. The tools are `createProduct`, `getProduct`, `createProductCategory`, `createProductGroup` and `createProductSupplier`. They belong to Bling MCP, a Model Context Protocol connector that lets users access and manage a Bling ERP account directly in Claude.